**My Claude Code plugin command only makes one MCP call. What should happen around it?**

This case matches the simple tool call pattern in the plugin-dev toolkit's MCP (Model Context Protocol) tool-usage reference, described there as a single tool call with validation. It has four steps:

```markdown
Steps:
1. Validate user provided required fields
2. Call mcp__plugin_api_server__create_item with validated data
3. Check for errors
4. Display confirmation
```

Validation comes first, so the command confirms that the user supplied every required field before anything is sent. The tool, here the example `mcp__plugin_api_server__create_item`, then receives the validated data. After the call, the command looks for errors and finishes by showing the user a confirmation.